**`sessions.resources.list` spellings by language**

The resources list call in Claude Managed Agents (beta) wraps `GET /v1/sessions/{session_id}/resources` and returns a session's resources, such as mounted GitHub repositories, with their IDs. Its spelling depends on the client:

| Client | Call |
| --- | --- |
| Python, TypeScript, Ruby | `client.beta.sessions.resources.list()` |
| Go, C# | `client.Beta.Sessions.Resources.List()` |
| Java, Rust | `client.beta().sessions().resources().list()` |
| PHP | `$client->beta->sessions->resources->list()` |
| CLI | `ant beta:sessions:resources list` |

Each returned resource has the `id` (`ID` in C# and Go) that update requests use.